**CrowdSec skill for Claude: troubleshooting**

The CrowdSec skill for Claude, a plugin in the Claude marketplace, covers troubleshooting of the CrowdSec Security Engine as well as its setup. Three kinds of problem are named in its listing: parsing failures, missing alerts and blocking issues. The skill addresses them with structured diagnostic steps. An example prompt from the listing is "Why isn't CrowdSec detecting SSH brute-force attacks?"